# Annotated listing: the outer loop of a Managed Agents client

Below is the connection code of Anthropic's TypeScript reference custom tool loop for Claude Managed Agents. `sessions` is the SDK's `beta.sessions` object, `track` records one event in `seen`, `calls`, `states` and `done`, and `updateTasks` starts or aborts approval prompts and tool runs.

```typescript
while (true) {
  let stream;
  try {
    stream = await sessions.events.stream(session.id);                        // A
    if ((await sessions.retrieve(session.id)).status === "terminated") break; // B
    seen.clear(); calls.clear(); states.clear(); done = false;                // C
    for await (const event of sessions.events.list(session.id)) track(event); // D
    updateTasks();                                                            // E
    if (done) break;
    try {
      for await (const event of stream) {
        track(event);
        updateTasks();
        if (done) break;
      }
    } catch (error) {
      console.log(`Stream failed, reconnecting: ${error}`);                   // F
    }
  } catch (error) {
    if (!(error instanceof Anthropic.APIError)) throw error;                  // G
    const status = error.status ?? 500;
    if (status < 500 && ![408, 409, 429].includes(status)) throw error;
    console.log(`Connecting failed, retrying: ${error}`);
  } finally {
    stream?.controller.abort();
  }
  await sleep(1000);
}
```

**A.** Opening the stream before listing history leaves no gap for an event to fall into.

**B to D.** A terminated session stops the loop. Otherwise the four pieces of event state are reset and rebuilt from the whole history. The map of started tasks is left alone in C, so a step that is still needed and already has a task is not started again.

**E.** One call after the replay means that work starts from the final state, never from calls that later history closed. The `done` check explains a precondition: send the `user.message` first, or a history whose last turn is over ends the loop immediately. The other precondition is `@anthropic-ai/sdk` 1.19.0 or later, the first version with permission policies on custom tools.

**F.** Any failure while reading an open stream reconnects, because some runtimes raise their own timeout error.

**G.** Failures in A, B or D are thrown unless they are an `Anthropic.APIError` with status 408, 409, 429, 5xx or none. Every attempt aborts its stream, and the next begins a second later.